Ramp Router's linked billing (beta), in which Anthropic bills a customer for Claude usage in the router, offers two ways to pay: an existing Anthropic commitment or pay as you go. Its Claude Marketplace listing adds two limits. Some credits can't be used, and any subscription that Ramp Router charges is billed separately from the Claude usage.